Sofia, a technical writer, asked Cowork in Claude Desktop to copy her team's handbook repository from GitHub, fix broken links and send the edits back. Getting the repository worked, but sending the changes failed. Her task had restricted network access.

Claude Desktop v5.11492.0 (2026-11-12) limited GitHub access in Cowork tasks with restricted network access to clone and fetch only. In these tasks `git push`, Git LFS (large file storage) and SSH remotes no longer work. Deployments that use the organization's own model provider saw no change.

Sofia can still have such a task clone the repository, fetch updates and make the edits. She should not plan on the task pushing to GitHub, and she should not give it an SSH remote or rely on Git LFS there.